Where an organization keeps its data can decide whether it may write host rules for Claude through the Claude Tag API. One that stores data outside the US can neither add nor update domain entries, the Bundle rules that allow or block Claude's requests to hosts, even though it is on Claude Enterprise, which the beta API requires. Such an organization is counted among the organizations with restricted changes.